`OfClientSecretPost` is a variant of `anthropic.BetaManagedAgentsMCPOAuthRefreshParamsTokenEndpointAuthUnion` in the Anthropic Go SDK. It can carry the OAuth client secret used for refreshing an MCP OAuth credential stored in a Claude Managed Agents vault. The variant takes a pointer to `anthropic.BetaManagedAgentsTokenEndpointAuthPostParam`, whose `ClientSecret` field is a plain string. The union is assigned to `TokenEndpointAuth` in the credential's `Refresh` block.

```go
TokenEndpointAuth: anthropic.BetaManagedAgentsMCPOAuthRefreshParamsTokenEndpointAuthUnion{
    OfClientSecretPost: &anthropic.BetaManagedAgentsTokenEndpointAuthPostParam{
        ClientSecret: "abc123...",
    },
},
```